Orchestrator-subagent and message bus can both handle multi-step workflows, and Anthropic's "Multi-agent coordination patterns" distinguishes them by how predictable the workflow structure is. Orchestrator-subagent, where a lead agent delegates to subagents, fits when the sequence of steps is known in advance. A message bus, where agents publish and subscribe to events, fits when the workflow emerges from events and may vary based on what is discovered. As conditional logic accumulates in an orchestrator to cover more cases, the message bus makes that routing explicit and extensible.